The advisor tool on the Claude API (beta, type `advisor_20260301`) takes no parameters when the executor model calls it. The executor is the faster model working on the task, and the advisor is the higher-intelligence model it consults. On each call, the executor's history is forwarded automatically: the task, every tool call and every result. The advisor therefore sees what the executor has done.